**The two rollout checks shared by Helm, Argo CD and `kubectl apply` tunnels**

The rollout checks for a Claude Enterprise MCP tunnel on Kubernetes are two commands, run in this order whether the change went out through Helm, Argo CD or `kubectl apply`:

```bash
kubectl -n mcp-tunnel rollout status deployment/mcp-tunnel
kubectl -n mcp-tunnel get pods -l app.kubernetes.io/component=gateway
```

The first watches the deployment and the second lists the gateway pods. Count the change as complete when no old pod is left and each new pod is Ready, which means connected to Anthropic.